Checking whether a claim is true, tracking down its sources, pulling exact quotes out of API documentation and obtaining a deep research report that cites original sources are all tasks that one Claude marketplace listing claims for its plugin. That plugin is Parallel Search, and these uses are taken from its own description on claude.com.